**Troubleshooting: the hill-climbing eval reported completion, but results are missing**

*Applies to:* the `/claude-api hillclimb` loop, in which an eval runner for a Claude-powered app is started as a background `Bash` command and writes into a per-round directory, `vN/`.

*Symptom:* The completion notification arrived, yet the round's output looks incomplete.

*Diagnosis:* The notification does not prove on its own that the eval finished, so check the disk before trusting it. Two conditions should hold. The file `vN/results.jsonl` should contain N×R rows, that is, the number of cases times the number of repetitions, and `vN/summary.json` should exist. With 40 cases at 3 repetitions, anything under 120 rows is short. The file `vN/progress.txt` helps too: the eval scaffold's runner copies its progress line there, in the form `k/N done ... ~Ns left`, which it prints every 30 seconds.

*Likely cause:* Look at how the command was launched. With `run_in_background: true` and no `timeout`, a `Bash` command may be stopped after 30 minutes. A run can also hit an explicit limit that was set too low.

*Fix:* Launch the same command again, this time with a `timeout` that covers the run (normally no higher than 7200000 ms). Resume is idempotent per (case, rep) pair, so the runner picks up where it left off instead of starting over.

*Afterwards:* Once the row count is right and the summary file is present, finish the round by regenerating `report.html` with the report builder, in its full or lite form.